A developer at a trivia night business wants her Linux bot to react to typed answers and to commands arriving during a video session, and she is looking for where that logic would go. The `BotDelegate` class in the Zoom plugin's Linux Video SDK example, "Session Join Pattern", already contains the relevant `IZoomVideoSDKDelegate` callbacks as stubs, meaning overrides with empty bodies. Three concern chat:

```cpp
virtual void onChatNewMessageNotify(IZoomVideoSDKChatHelper*, IZoomVideoSDKChatMessage*) override {}
virtual void onChatMsgDeleteNotification(IZoomVideoSDKChatHelper*, const zchar_t*, 
                                        ZoomVideoSDKChatMessageDeleteType) override {}
virtual void onChatPrivilegeChanged(IZoomVideoSDKChatHelper*, ZoomVideoSDKChatPrivilegeType) override {}
```

Two concern the command channel:

```cpp
virtual void onCommandReceived(IZoomVideoSDKUser*, const zchar_t*) override {}
virtual void onCommandChannelConnectResult(bool) override {}
```

All three chat callbacks start with an `IZoomVideoSDKChatHelper*`. `onCommandReceived` gets a user and a `const zchar_t*`, and `onCommandChannelConnectResult` gets a `bool`. As written the example ignores these events, so she replaces the empty bodies with her own code.